**Closing a V2 session by hand or at block exit**

A session created through the V2 API of the TypeScript Agent SDK, which version 0.3.142 dropped, could be ended at a point of the developer's choosing or at the end of its block. The manual route looked like this:

```typescript
const session = unstable_v2_createSession({ model: "claude-opus-4-7" });
session.close();
```

For automatic closing on block exit, the `const` was replaced by an `await using` declaration, a feature that needs TypeScript 5.2 or later.